**A claude.ai login that is stored but not sent**

Developers who move Claude Code onto their organization's LLM gateway may wonder whether their saved claude.ai login disappears, or whether it travels to the gateway alongside the new credential. Neither happens. The login remains saved on the machine, and requests authenticated with the gateway's credential go out without it. This behavior holds while a gateway credential variable or `apiKeyHelper` is active.